# Self-test: the claude-api skill and its migrate subcommand

These questions cover `claude-api`, an Agent Skill that gives Claude reference material for the Claude API, and `/claude-api migrate`, which updates code for a newer Claude model.

**1. Which two commands install the skill manually as a Claude Code plugin?**

```text
/plugin marketplace add anthropics/skills
/plugin install claude-api@anthropic-agent-skills
```

**2. Can Claude Code do that installation for you?**
Yes. Tell it: "Install the claude-api plugin from the anthropics/skills plugin marketplace".

**3. A request sets `top_k`. What happens to it in a migration to Claude Opus 4.8?**
It is removed, along with `temperature` and `top_p`. The same removal applies when the target is Claude Opus 4.7.

**4. What replaces `thinking: {type: "enabled", budget_tokens: N}`?**
The skill converts it to `thinking: {type: "adaptive"}`, one of the breaking parameter changes that it handles.

**5. The code prefills the assistant message. What does the skill do with that pattern?**
Where applicable, it converts the prefill to structured outputs.

**6. The code reads response content immediately after the call returns. What is added, and where?**
A check for `stop_reason: "refusal"` is added, and it runs before the content is read.

**7. The project contains fallback code from an earlier preview. Is it left alone?**
No. Fallback code written against earlier preview shapes is updated as part of refusal handling.